An MCP server that uses revision 2026-07-28 of the Model Context Protocol may send replies without `resultType`, `ttlMs`, or `cacheScope`. Claude Code releases earlier than v2.1.302 reported a failure for such a server, and on those releases the fix is to update Claude Code. You can recognize the case by opening `/mcp` inside a session, where the affected server carried the status `tools fetch failed`.